AdisInsight is a Claude connector for pharmaceutical drug and clinical trial intelligence, powered by Springer Nature. Among the capabilities its marketplace listing describes, it lets users analyze competitive landscapes by company portfolios. It can also generate interactive charts, which visualize two things: pipeline distributions and trial landscapes. The connector's tool list includes one named generate_chart.